Why does one prompt come back quickly while another takes many minutes? A developer of a warehouse robotics simulator notices the gap after adopting Claude Fable 5. The slow prompt asks the model to read the existing modules, write a new path planner, and confirm that it works.

That request combines the three activities that especially lengthen a turn: gathering context, building, and self-verifying. At higher settings of effort, the primary control over the intelligence, latency, and cost trade-off, Claude Fable 5 can spend many minutes on one hard task of this kind.

Longer turns are the default behavior of Claude Fable 5, and they rank among the largest shifts that teams encounter when adjusting to it. The developer should plan for them by adjusting client timeouts, streaming, and progress indicators.